**Getting a user's video into a window with the Zoom Video SDK on Windows**

To show someone's video, the rendering example in the Zoom plugin (partner-built folder of anthropics/knowledge-work-plugins) takes two steps. First it asks the user object for its canvas with `GetVideoCanvas()`, which yields an `IZoomVideoSDKCanvas*`. Then it attaches that canvas to a window, giving three arguments: the handle, an aspect setting and a resolution setting. Success is confirmed by comparing the result with `ZoomVideoSDKErrors_Success`. The attaching call is the Canvas API's `subscribeWithView`:

```cpp
ZoomVideoSDKErrors err = canvas->subscribeWithView(
    hwnd,
    ZoomVideoSDKVideoAspect_PanAndScan,
    ZoomVideoSDKResolution_Auto
);

if (err == ZoomVideoSDKErrors_Success) {
```